**Q: Does Kodif do anything for support agents' productivity, apart from running fully autonomous workflows?**

Yes. Enhancing agent productivity is one of three ways that Kodif, the customer support automation platform, uses Claude in Amazon Bedrock. As Anthropic's case study describes it, Claude analyzes incoming tickets, works out the customer's intent, and draws on knowledge base articles to generate responses. The system also brings in context from previous tickets and relevant documentation so that the responses are comprehensive. The other two uses are autonomous agents for workflows like refunds and cancellations, and turning support data into business intelligence.